**Q: I'm a researcher and my experiments were all run on Claude Opus 3. Is there any route to keep querying that exact model?**

There is a route, but it is by request. Anthropic retired Claude Opus 3 (`claude-3-opus-20240229`) on January 5, 2026, and from then on all requests to the model returned an error. Researchers could request ongoing access to Claude Opus 3 on the API through the External Researcher Access Program. For work that doesn't depend on that specific model, Anthropic recommended upgrading to Claude Opus 4.5, which it described as offering significantly improved intelligence at a third of the cost.